A logistics firm buys a shipment-tracking assistant from a vendor that builds on Claude Platform. The firm also has its own Anthropic account for unrelated work. Following a cloud key guide at the vendor's request, its cloud engineer reaches a prompt for an Anthropic organization ID and is about to enter the firm's own.

That would be a mistake. When a customer of an Enterprise Frontier Safeguards (EFS) platform creates an encryption key with the AWS KMS, Google Cloud KMS or Azure Key Vault guide, they enter the vendor's organization ID, supplied in the vendor's instructions, even if their company has one. The engineer skips the parts headed "In Claude" and anything about the Claude Console, since the vendor does those. Where the guide says to contact Anthropic, the engineer contacts the vendor instead.